**Error: `fallback_credit_token: does not belong to this account`**

This is the wording that the wrong-organization error takes on two platforms: Amazon Bedrock and Claude Models on Google Cloud (Google managed). Elsewhere, the same 400 `invalid_request_error` ends with `this organization`. It comes from fallback credit, the beta that lets a refused request be retried on another Claude model without caching the conversation at full cost twice. On those two platforms, the credit token is bound to the caller identity, and there are no workspaces. Resend the retry with the credentials that the refused request used.